People and API clients draw on the same allowance when they add credentials to a Claude Tag Bundle. The Claude Tag API (beta, Claude Enterprise organizations only) accepts new credentials until the Bundle holds 100 in all. For example, a Bundle with 95 credentials added through the API and 5 added by people is at the limit. The next attempt to add one through the API fails with status `400`, and the error code it carries is `credential_limit_exceeded`.